**Q: We're an enterprise shop, half .NET and half Java. Does Anthropic have official Claude API clients for both, and do they follow each ecosystem's conventions?**

Yes, each has its own official SDK. The Anthropic C# SDK is the NuGet package named `Anthropic`, with `13.25.0` as its latest version. It targets .NET Standard 2.0+ and integrates with the `IChatClient` interface. The Anthropic Java SDK is `com.anthropic:anthropic-java`, with `3.27.0` as its latest version. It uses the builder pattern and handles asynchronous calls with `CompletableFuture`. The version numbers differ widely, 13 versus 3 for the major version, so pin each package by its own number. Both SDKs are general-purpose Messages API clients.